Oksana is writing a typed client for her museum's visitor-guide agent and wants a switch statement that covers every kind of delta label the API defines. She would rather not guess at the cases or leave one out.

In the beta Claude Managed Agents API for Amazon Bedrock, the type she needs is `BetaManagedAgentsBedrockDeltaType`, and it has exactly two values:

```
BetaManagedAgentsBedrockDeltaType = "agent.message" or "agent.thinking"
```

Her switch therefore gets two branches, one for `"agent.message"` and one for `"agent.thinking"`. Both values are strings that begin with `agent.` followed by a single word, so Oksana copies them character for character into her client's enum.